Page-based pagination is one of the features that files picked up in the changelog announcement where Anthropic took three offerings out of beta. That announcement covered the Skills API and Enterprise user management too, but the pagination addition was stated for files. It belongs to the Files API, which developers reach at `/v1/files` and can now build on as a stable API.